The onboarding flow of a wedding-planning tool has five screens, and the last one asks Claude to draft a day-of timeline. The developer placed the call that registers the planner's business on that same final button, milliseconds before the draft request goes to Claude Models on Google Cloud (Google managed).

That registration creates a user profile, the record whose ID attributes requests to an end customer. On Claude Models on Google Cloud (Google managed), a new profile can take a minute or more to arrive, so creating it right before the first request leaves no time for that. The fix is to move the creation call to signup, on the first screen, and store the profile's ID with the account. The later timeline request then sends that stored ID in the `anthropic-user-profile-id` header.